**Content block types for Files API uploads, with their MIME types**

A content block is one item in the `content` list of a Claude Messages API message. For files stored with the Claude Files API, each block type covers certain formats:

| Block type | Files | MIME types |
| --- | --- | --- |
| `document` | PDF, plain text | `application/pdf`, `text/plain` |
| `image` | Images | `image/jpeg`, `image/png`, `image/gif`, `image/webp` |
| `container_upload` | Datasets, others | Varies |

The `document` block serves text analysis and document processing, the `image` block serves image analysis and visual tasks, and `container_upload` serves data analysis and visualization by sending the file to the code execution tool.